**Stamping "as of" on a trail-race summary**

A running-club app summarizes race registration pages and wants to label each summary with the link, the retrieval time and an expandable copy of the text.

In a Messages API response, one call to Claude's web fetch tool appears as two blocks. The `tool_use_id` of the result repeats the `id` of the request, which pairs them:

```json
[
  {
    "type": "server_tool_use",
    "id": "srvtoolu_01234567890abcdef",
    "name": "web_fetch",
    "input": { "url": "https://example.com/article" }
  },
  {
    "type": "web_fetch_tool_result",
    "tool_use_id": "srvtoolu_01234567890abcdef",
    "content": {
      "type": "web_fetch_result",
      "url": "https://example.com/article",
      "content": {
        "type": "document",
        "source": { "type": "text", "media_type": "text/plain", "data": "Full text content of the article..." },
        "title": "Article Title"
      },
      "retrieved_at": "2025-08-25T10:30:00Z"
    }
  }
]
```

The `web_fetch_result` object supplies `url` and `retrieved_at`. The page text is in the nested `document` block's `source.data`. Results are cached, so the text might not be the URL's latest version.